Because image jobs in QuickDesign run asynchronously, a job started earlier can be picked up later by its request ID. Resuming the polling, with an optional download, is done with `image wait <requestId> [--timeout] [-o path]`. A single check uses `image status <requestId>`, and a completed job's output comes from `image result <requestId> [-o path]`. Past jobs appear under `image history`, while `image models` reveals the available image models. The command that starts such a job in the QuickDesign CLI, optionally polling with `--wait` and saving with `-o`, is `quickdesign image generate --prompt … [--model] [--wait] [-o path]`.